# Questions about MCP, plugin, and Claude Desktop events in Claude Code telemetry

**What do MCP events keep when `OTEL_LOG_TOOL_DETAILS` is unset?**
Claude Code's OpenTelemetry events `tool_result` and `tool_decision` drop argument content, and tools on user-configured Model Context Protocol (MCP) servers show up under the literal `tool_name` `"mcp_tool"`. `mcp_server_scope` survives on `tool_result`, and `tool_source` survives on `tool_decision`.

**Does Claude Desktop differ?**
Yes, for its in-process servers in sessions it owns. There, both events hold on to the `mcp_server_name`/`mcp_tool_name` pair in `tool_parameters`.

**Can I spot plugin-provided servers without detailed logging?**
You can. `mcp_server_connection` loses `server_name` and the error message, yet `is_plugin`, `plugin_id_hash`, and `plugin.name` remain. A plugin that isn't from Anthropic has its name shown as `"third-party"`. With `OTEL_LOG_TOOL_DETAILS=1`, the event describes connects, disconnects, and connection failures using `server_name`, `transport_type`, `server_scope`, and error detail.

**Which attributes should a connection rule query?**
Use `status`, `server_name`, `is_plugin`, and `error_code` on `mcp_server_connection`.

**How do I learn where an installed plugin came from?**
Look at `plugin_installed`, whose key attributes are `plugin.name`, `marketplace.name`, and `marketplace.is_official`.

**Are sign-ins recorded?**
The `auth` event logs the `/login` and `/logout` commands with `action`, `success`, and `error_category`.

**Where do Simulator tool actions in Claude Desktop appear?**
They are in `host.mobile_simulator.action` events, described by `sdk_host.action`, `sdk_host.device_id`, `sdk_host.url`, and `sdk_host.success`.